**Changing or archiving a federation issuer**

Modifying a federation issuer through Anthropic's beta Organization API takes `POST /v1/organizations/federation_issuers/{federation_issuer_id}`, and archiving one takes the same request with `/archive` appended, `POST /v1/organizations/federation_issuers/{federation_issuer_id}/archive`. An Admin API key won't work for either, because both need an `org:admin` OAuth access token. These operations are named Update Federation Issuer and Archive Federation Issuer.